The Loopio plugin for Claude includes three tools for the Loopio content Library:

```
search_library_entries
create_library_entry
update_library_entry
```

As their names indicate, they cover searching Library entries, creating an entry and updating an entry. Loopio is an AI-powered RFP (request for proposal) and proposal response platform, and its Claude Marketplace listing says the plugin lets users securely access and manage the Library. An active Loopio subscription is required.